If Cowork on a Windows PC reports that it couldn't attach a file and then sends the message anyway, the file's encryption and location may explain it. A file encrypted with EFS is left out when it sits in some sync folders or on a local drive that isn't the app's data drive. Scheduled tasks behave the same way and run without the file, with Claude informed. This attachment rule was introduced by Claude Desktop v6.28899.6 on 2026-11-20.